Agent Skills, which give Claude folders of instructions, scripts, and resources, are stable on four platforms: the Claude API, Claude Platform on AWS, Claude Models on Google Cloud (Anthropic managed), and Microsoft Foundry. Foundry carries restrictions. Only Hosted on Anthropic deployments support Skills there, and the skill version download endpoint, `GET /v1/skills/{skill_id}/versions/{version}/content`, is not supported on Foundry.